Claude Opus 5.5 and Claude Sonnet 5.5 figures on Anthropic's SWE-bench Pro subset are counted over 478 of its 482 problems, as are the Claude Fable 5.1 and Claude Sonnet 5 figures shown next to them. Both 5.5 models ran a benchmark version whose grading containers can reach only internal package mirrors. That version drops one problem whose test needs a live website, and the reference solution fails there on three others.